**How design questions about MCP filesystem operations are settled**

How should two writers to an MCP resource avoid a lost update, and which read semantics fit the protocol? Questions like these are technical design matters inside the scope of the Model Context Protocol (MCP) Filesystems Working Group. They are decided by agreement of the group rather than by its Leads acting on their own, and the charter's name for this level of authority is WG consensus.